A tester on a pharmacy-student quiz app files a bug: the app names `claude-opus-4-8` as backup for `claude-fable-5-2`, yet one question still came back refused. The tester concludes that the backup was never tried.

The result means the opposite. The app uses server-side refusal fallbacks, a beta Claude API feature in which the `fallbacks` parameter makes the API re-run a declined request on another model in the same call. On such a request, `stop_reason: "refusal"` on the final response means that the whole chain refused: the primary model declined, and every fallback model declined as well. The TypeScript code still needs a refusal path, and the `stop_details` object describes the refusal:

```typescript
if (response.stop_reason === "refusal" && response.stop_details) {
  console.log(`Every model refused: ${response.stop_details.explanation}`);
}
```